Zero of 198 questions and 1 of 300 tasks: that is how seldom executor models asked for advice in Anthropic's GPQA Diamond and Chartography runs with the advisor tool (beta). The GPQA Diamond executors were Claude Haiku 5.5 and Claude Sonnet 5.5, and the Chartography executor was Claude Opus 5.5 at `low`. None beat its solo score beyond noise, and the Chartography pairing scored lower. The coding pairing, Opus 5.5 at `high`, asked about 1.4 times per attempt and left 4% of attempts unadvised. The metric to track on your own tasks is this consult rate.